A customer of a car rental chatbot reported an odd answer on the third message. The on-call engineer wants to replay that exchange from a shell without starting the whole application.

The `ant` CLI sends multi-turn Claude Messages API requests in two ways. One is a YAML body with `model`, `max_tokens` and a `messages` list, here for Claude Sonnet 5.6:

```bash
ant messages create <<'YAML'
model: claude-sonnet-5-6
max_tokens: 1024
messages:
  - role: user
    content: I need a van.
  - role: assistant
    content: For which dates?
  - role: user
    content: This weekend.
YAML
```

The other is one `--message` flag per message, in conversation order:

```bash
ant messages create \
  --model claude-sonnet-5-6 \
  --max-tokens 1024 \
  --message '{role: user, content: "I need a van."}' \
  --message '{role: assistant, content: "For which dates?"}' \
  --message '{role: user, content: "This weekend."}'
```

The replay ends with a `user` message, since Claude Sonnet 5.6 returns a 400 error for a final `assistant` message (a prefill).